**I'm new to this and a bit worried. What happens if something of mine on the Claude Design site can't be moved into Claude at all? Is there another way to save it?**

There is: download it as a ZIP. Anthropic's December 1, 2026 changelog entry says that to keep anything that can't be moved, its owner downloads it as a ZIP before December 14, 2026. That date is when the standalone Claude Design site at claude.ai/design closes. The owner is the person who does the download, so if the item belongs to someone else, ask them to handle it before the deadline. Chats and comments aren't included in a project's ZIP download.